# How to confirm that a new federated connection works in Claude Tag

Use these steps after connecting a gateway, AWS role, Google Cloud identity, or authorization server through Claude Tag's **Federated agent access** page. They rule out problems that have nothing to do with federation, so run them before any deeper troubleshooting.

1. **Check that the connection applies to the channel.** Connections are added to bundles, and a bundle is applied in the places where the connection should be usable. Confirm that the channel you are testing in is covered.
2. **If the channel isn't covered, apply the bundle more widely.** An AWS role or a token endpoint can be connected in only one bundle. A second attempt produces "This role is already connected in the bundle `<bundle>`." or "This token endpoint is already connected in the bundle `<bundle>`." Apply the existing bundle in more places instead of connecting again.
3. **For a gateway, read the scope's custom instructions.** They must name the gateway's address, because that is how Claude knows the gateway exists.
4. **Test in a new thread.** A thread that was already running when you added the connection isn't told about it.
5. **To keep using an older thread,** ask Claude for the service by name, or send this message in that thread:

```
@Claude !restart
```

Sometimes an AWS role belongs in a different bundle altogether. In that case, delete the connection from its current bundle, connect the role again from its own dialog, and pick the new bundle there.